Bash snippets from a coworker are no help in the PowerShell window of a developer building a quarry's truck-weighing log. He wants Claude to reach the log's private tools and needs the Windows way to write the setup files.

The quickstart for MCP tunnels, a Claude Platform research preview for calling private MCP servers, has a PowerShell version. It pipes here-strings to `Set-Content`, both for `hello_server.py` and for `data/tls.ext`:

```powershell
@"
subjectAltName = DNS:$env:TUNNEL_DOMAIN,DNS:*.$env:TUNNEL_DOMAIN
authorityKeyIdentifier = keyid,issuer
extendedKeyUsage = serverAuth
"@ | Set-Content -NoNewline -Encoding ascii -Path data/tls.ext
```

His coworker's macOS/Linux steps use `cat` heredocs instead. There are two more differences. The certificate signing request goes to `data/server.csr` on Windows and to `/tmp/server.csr` on macOS/Linux. The macOS/Linux steps also finish certificate generation with `chmod 644 data/tls.key`, which the PowerShell steps don't include.